Azure Monitor, Azure Log Analytics, and Cost Management are the standard Azure tools for observing Claude in Microsoft Foundry. Azure Monitor tracks API usage, latency, and error rates. Azure Log Analytics lets you query and analyze request/response logs. Cost Management monitors the costs associated with Claude usage and forecasts them. Monitoring Claude on Foundry therefore follows ordinary Azure patterns.